**Q: When does a more capable Claude model actually earn its keep? And is there anything the smaller ones are better for?**

A more capable Claude model, such as Opus or Fable, helps most with ambiguity and with long tasks where one wrong step carries into everything that follows. On work like that, it is more likely to land on the right answer, and it often gets there in fewer turns, meaning fewer rounds of back-and-forth with you. A less capable model, such as Sonnet compared with Opus, has a different advantage: it answers faster. It does its best work when the task is specific and more bounded.